**Porting a refusal handler from the Claude API to Microsoft Foundry. Does the beta header for the retry credit need to change?**

You can keep it. Microsoft Foundry lists the same four fallback credit headers as the Claude API, and any single one will do: `fallback-credit-2026-07-01`, `server-side-fallback-2026-07-01`, `fallback-credit-2026-06-01` or `server-side-fallback-2026-06-01`.

What may need attention is the model. Fallback credit, the Messages API beta that lowers the price of retrying a refused request on another model, covers the same ten models on Microsoft Foundry (hosted on Anthropic) as on the Claude API. Microsoft Foundry (hosted on Azure) lists only Claude Opus 5.5, Claude Opus 5, Claude Sonnet 5.6 and Claude Sonnet 5.5. After the port, read `usage.fallback_credit` on a retry and look for the `redeemed` status.